**Q: What output format should I request so Claude's deck narration stays organized by slide?**

Use the tag layout from the Claude Cookbook's slide narration prompt. A single `<narration>` block wraps the whole output, and inside it each page of the deck gets its own `<page_narration>` element with a numbered `id`, starting at 1. The prompt shows Claude this template:

```text
Structure your response like this:
<narration>
<page_narration id=1>
[Your narration for page 1]
</page_narration>
<page_narration id=2>
[Your narration for page 2]
</page_narration>
... and so on for each page
</narration>
```

The Cookbook's Python code then pulls out everything between the outer `<narration>` tags with a regular expression and treats a missing complete block as an error.